**A Git sync completed, but members still have the old plugin**

Your repository change synchronized into a Claude Enterprise marketplace, the organization-owned plugin's `latest_version_id` moved, and members are still served the previous version. One explanation is that the plugin holds new Git and Plugins API versions back until someone chooses them, which leaves room to scan and test a build first. Check `served_version_pinned`: `true` means the plugin is pinned. You cannot turn that off, so each such version has to be chosen before members get it.